**Full deployment sequence of riv2025-long-horizon-coding-agent-demo**

The full deployment sequence in Anthropic's archived `riv2025-long-horizon-coding-agent-demo` has five steps. The first applies if CDK stack resources changed, and the third is optional, for when runtime environment variables changed.

```bash
make deploy-infra         # 1. if stack resources changed
# 2. build and push the Docker image to ECR
make update-runtime-env   # 3. optional, if env vars changed
make reset                # 4. reset agent state for a fresh run
make launch               # 5. launch a new session
```

Instead of running the last command, one can let the issue-poller workflow trigger a session.